**How do I turn off idle compaction in Claude Code?**

Open `/config` and use the `Idle compaction` row. Claude Code 2.1.302 added that row, and it works in both directions: it turns idle compaction off, and it turns it back on if you want it again later.

The same 2.1.302 release also changed the notices that Claude Code shows after an idle compaction has happened. Those notices now say how to turn idle compaction off, so the instructions appear at the moment you run into the behavior.